# Connectors, skills and desktop extensions compared (Claude Team and Enterprise)

An Owner setting up a Claude Team or Enterprise organization meets three features that extend Claude, each with its own control.

| | Connectors | Skills | Desktop extensions |
|---|---|---|---|
| Example or location | Google Drive, Gmail, Microsoft 365, Slack, a CRM via a custom connector | "Draft a grant report in our format" | The Claude Desktop app |
| Main control | Which are available and what each may do | Who can create, share and publish | The allowlist |

**Pick a connector when the information lives in another system.** Claude reads from that system when doing so is relevant to the user's request, and it can take actions there if the organization allows them.

**Pick a skill when Claude needs the organization's method.** A skill packages instructions and reference files that teach Claude how the organization performs one specific task.

**Review desktop extensions early.** Their starting state is open: until the organization turns on the allowlist, desktop extensions in the Claude Desktop app remain open.

Skills raise a common data question, since they can contain reference files. Anything put into a skill is handled like any other input to Claude. By default it isn't used to train models. People see it only where it has been shared, and admins only through routes such as the organization-wide data export that the Primary Owner can run.

A program lead who wants Claude to read a document from Drive and write it up in the organization's report format is describing two needs. The Google Drive connector supplies the document, and a skill supplies the format.